Claude 3D Builds, the beta feature in which Claude designs a 3D model of an object a user describes, can be started in two ways. The first is to ask Claude to use 3D Builds in a chat. The second goes through the sidebar: the user opens Your library or Artifacts, selects +, and chooses 3D Builds.